**Finding a real bug in Agent Battle's own code**

A real bug in the Agent Battle workshop's code gets described and not patched in place, so that the facilitator can make the fix upstream. Workshop rules put `setup.sh`, `host.sh` and the `bot/`, `harness/` and `event/` directories off limits for editing while Claude troubleshoots a participant's machine. The rule is written into the `cwc-fix` command, at `agent-battle/.claude/commands/cwc-fix.md` in anthropics/cwc-workshops.